`span.outcome_evaluation_ongoing` events arrive while the grader is running in a Claude Managed Agents (beta) session. The grader is the separate evaluator, with its own context window, that scores an outcome's artifact against a rubric. Each of these heartbeats carries the `outcome_id` and confirms that evaluation is in progress. The grader's reasoning stays opaque, so the heartbeat does not reveal what it is thinking.